Ines has delayed her company's Claude rollout for a month. As the administrator, she worries that whichever apps she links, and whichever teams she gives them to, will be locked in, so she keeps a spreadsheet of hypothetical scenarios instead of turning anything on.

She can stop waiting. In Claude Enterprise, connector settings are freely reversible. A connector gives Claude access to an application such as a drive or wiki, and three things about it can be changed later in organization settings: which connectors have been added, how each group is scoped, and whether access is read-only or read-write.

One caution applies to later changes. Widening access costs members nothing, while revoking write access or removing a connector breaks the workflows members built on it. If Ines narrows anything later, she should handle it with care and announce the change.